A platform engineer at a fintech startup already collects logs from the company's services in one place and wants Cowork activity there too, labeled as production data from his team. Cowork monitoring, available for Team and Enterprise plans, sends events to an OpenTelemetry (OTel) collector. He fills in five fields under **Monitoring** in **Organization settings > Data and privacy**:

- **OTLP endpoint**: the collector URL, such as `https://collector.example.com`
- **OTLP protocol**: the transport protocol, `http/json` or `http/protobuf`
- **OTLP headers**: authentication headers for the collector, such as `Authorization=Bearer your-token`
- **Resource attributes**: OTel resource attributes attached to exported events, such as `deployment.environment=prod,team=platform`
- **Content capture**: optional content that events carry in addition to metadata, such as **Tool inputs**

His labels go in **Resource attributes**. After saving, he starts a new Cowork session, because running sessions can keep the old configuration.